**A narrower list takes effect by itself in Anthropic Sandbox Runtime**

When a new srt release on Windows (alpha) makes fewer user-profile paths readable to sandboxed commands, the user need not act. A grant made with the older list on the same profile is run again with no prompt, under the user's own account, ahead of the session; so is a grant whose run was interrupted. Dropped entries go, with the access they passed down and the empty directories created for them. Widened lists, grants for another profile, interrupted removals and records newer than the release are never handled so, and give `profile_grant_outdated`. The function doing all this is `initialize()`.